**How to Start Small: Four First Steps from Anthropic's Security Guidance**

Anthropic's guidance "Preparing your security program for AI-accelerated offense" attaches practical tips to its larger recommendations. Four of them give a security team a bounded first task.

1. **See what an attacker sees.** Internet-wide scan indexes are publicly searchable. Query one for your own IP ranges and domains, and the results show what an attacker's reconnaissance would turn up. For cloud assets, use the native inventory tools: AWS Config, Azure Resource Graph, or GCP Asset Inventory. Anthropic notes that these tools already exist and that the work is in querying them.

2. **Scan one service with an AI agent.** Choose an internet-facing service with few current owners, and direct the scan at its input handling and auth logic. Keep the agent isolated. Add a verification step, so that engineers act only on confirmed findings. When that service has been done properly, use it as a reasonable basis for estimating the cost of a broader scanning program.

3. **Put an identity-aware access proxy in front of internal services.** Full zero trust, in which every request between services is authenticated and authorized as if it came from the internet, is a multi-year program. The proxy adds device-verified access gated by multi-factor authentication without fundamentally changing the services' architecture. Each major cloud provider has a native option, and several open-source and commercial alternatives serve on-premises or multi-cloud environments.

4. **Move and rotate one credential.** Identify the single most widely shared credential, place it in your cloud's managed secrets store (every major cloud has one), and rotate it. Anthropic describes this as a useful forcing function for the rest. The broader goal is to replace static API keys, embedded credentials, and shared service-account passwords with short-lived, narrowly scoped tokens from an identity provider, because attackers with model-assisted code analysis will find long-lived secrets early.